**We disabled auto-updates. What happens when Claude Desktop gets too old for HIPAA?**

*Asked by an experienced device admin:* We set `disableAutoUpdates` so we control releases. What will members see?

In a Claude Enterprise organization with the HIPAA configuration, members on a Claude Desktop version below the minimum get an **Update required** dialog. Because you turned off automatic updates with the `disableAutoUpdates` key, that dialog tells them to ask their administrator, and you need to deploy each new version with your device management tool.

There is one variation. On macOS, and on Windows where Claude Desktop was installed from the `.msix` package, the dialog offers an **Update now** button instead once the newer version is on the device. The configuration requires v2.19675.0 or later, and Anthropic raises the minimum over time.